After one impressive demo, a developer at a travel agency declared his Claude booking-notes agent finished. Since then he has tweaked its wording by gut feeling whenever a colleague complains, never knowing whether a change helped.

What he lacks is continuous evaluation, one of the four qualities of effective agents in the Claude Academy course "Claude with Amazon Bedrock". Rigorous testing is the only reliable way to build an effective agent. The method has two parts: create evaluation criteria, then continuously test the agent's performance against real scenarios. That testing covers the prompts and the tool descriptions too.

For him, this means writing down what a good result looks like, collecting real cases such as the ones colleagues complained about, and running the agent against them again and again. The resulting feedback loop is essential for identifying weaknesses and improving reliability.